Diagnosis coding and inpatient procedure coding in the United States each follow a HIPAA-mandated code set, in effect since October 1, 2015 and revised every year. Diagnoses use ICD-10-CM, the Clinical Modification that the CDC's National Center for Health Statistics developed with authorization from the World Health Organization. Inpatient procedures use ICD-10-PCS, the Procedure Coding System that CMS developed. Someone working in Claude reaches both sets through a single integration, the ICD-10 connector.